**Extended thinking in brief: purpose, reach and restrictions**

Earlier Claude models reason under a fixed allowance of tokens. On Claude Platform this setting is called extended thinking. A request selects it with thinking type `"enabled"` and gives the allowance in `budget_tokens`. The setting is deprecated. It is meant for cases where adaptive thinking isn't available, and requests that set a budget migrate to adaptive thinking and effort. The two modes share their rules for thinking blocks, display, streaming and billing.

**Where it is the only thinking type.** Claude Haiku 4.5 has extended thinking alone, without adaptive thinking or effort. Claude Opus 4.5 also lacks adaptive thinking, but it supports effort together with the budget. Four older models have only extended thinking, on platforms that still serve them: Claude Sonnet 4.5, Claude Opus 4.1, Claude Opus 4 and Claude Sonnet 4.

**Where it is rejected.** Three more models accept `"enabled"`: Claude Mythos Preview, Claude Opus 4.6 and Claude Sonnet 4.6, with the setting deprecated on the last two. Every other model in Anthropic's list of thinking types by model answers `"enabled"` with a 400 error.

**Platforms.** The feature is offered on the Claude API, Amazon Bedrock (including `bedrock-runtime`), Claude Platform on AWS, Microsoft Foundry, and Claude Models on Google Cloud in both the Anthropic managed and Google managed forms.

**Restrictions on other fields.** Turning on extended thinking narrows the rest of the request. `tool_choice` can be only `auto` or `none`. The sampling parameters `temperature`, `top_p` and `top_k` are limited while thinking is on. An application on Haiku 4.5 that relies on another `tool_choice` value can't combine that value with a thinking budget.